Halfway through a conversation with Claude about a checkout bug, Mei realizes that describing her code in words is not enough. Two files and one folder in her shop's repository hold the logic, and she wants Claude to read them in this same conversation.

The GitHub integration in Claude chats fits this need, because it lets her hand over exactly those items. The steps are:

1. Click the "+" button in the lower left corner of the chat interface.
2. Select "Add from GitHub" from the drop-down.
3. Pick the specific files and folders in the file browser.
4. Send the message.

Claude accesses and processes the selected content when the message is sent, and uses it to inform its response. If Mei has not authenticated with GitHub yet, she is redirected to GitHub to do so before she can use the integration.